**I made a custom role with Claude Tag in Slack switched off and assigned it to a group, but those people are still chatting with Claude in Slack. Is it broken?**

Most likely the organization-level toggle is still off. On the Enterprise plan, the **Claude Tag in Slack** capability on a role does nothing until **Restrict to roles with Claude Tag access** is turned on. While that toggle is off, which is the default, every member can use Claude Tag no matter what their role grants. An Owner can turn it on from **Claude's access > Channels > Slack**, on the **Advanced** tab under **Access**. If someone keeps access afterward, check whether another of their roles grants the capability, because any single grant is enough.